Deleting a transcript is the step that ends its storage in Claude Managed Agents, a beta product. Until you take that step, the transcript persists. The reason lies in the type of resource involved: a session, which Managed Agents treats as stateful. This holds for a session whose agent uses dynamic workflows, the feature for running many agents from one agent-written program, as it does for other Managed Agents sessions.